One queue at a maker of warehouse barcode scanners receives cracked triggers, app glitches and slow syncing alike, although different engineers fix each. The developer already classifies tickets with Claude on the Claude API and needs finer labels beneath the broad ones.

User intent categories, the labels for what a customer wants, can be divided into subcategories. Three examples show the pattern:

| Category | Subcategories |
|---|---|
| Technical issue | Hardware problem, software bug, compatibility issue, performance problem |
| Account management | Password reset, account access issues, billing inquiries, subscription changes |
| Emergency support | Critical system failures, urgent security issues, time-sensitive problems |

With this split, a cracked trigger becomes a hardware problem, an app glitch a software bug and slow syncing a performance problem. A report that every scanner in a warehouse has stopped working belongs under emergency support as a critical system failure.